`/ai-governance-legal:matter-workspace list` is a subcommand of the matter-workspace skill in the AI Governance plugin (ai-governance-legal), part of Anthropic's claude-for-legal repository. It tells Claude to enumerate `matters/*/matter.md`, the summary file kept for each client matter, and to read each file's front-matter or first few lines to extract status. Claude then prints a table with this header:

```
| Slug | Client | Matter type | Status | Opened | Active |
```

The currently active matter is marked with `*`. If `_archived/*` holds any matters, they are shown under a separate "Archived" heading.